While drawing an architecture diagram for a chess tournament app, an engineer annotates each arrow to Claude with its endpoint and data terms. One arrow represents a job where Claude runs a script that fetches ratings for every entrant and returns the seeding order. The engineer is unsure which endpoint to write beside it.

That job is programmatic tool calling: Claude writes code that calls the app's tools inside a code execution container. The endpoint to which its data-handling terms apply is `/v1/messages` used with the `code_execution` tool, and the feature requires tool version `code_execution_20260120` or later on a supported model.

Three terms belong in the annotation. The feature is not eligible for zero data retention (ZDR), it is not eligible for HIPAA, and its data is retained for up to 30 days.